**My Home Screen is full, and as far as I know that's the only place the Claude widget can go. Any workaround?**

The Claude widget in Claude for iOS (iOS 18 and above) can also sit in Today View. Swipe right from the Home Screen or the Lock Screen to get there, then follow the same steps as for the Home Screen: touch and hold a widget or an empty area until things jiggle, tap Edit in the upper-left corner, tap Add Widget, search for and select Claude, tap Add Widget, and finish with Done. Interactions started through the widget's chat, microphone and camera buttons count toward your usage limit.